A security reviewer named Ingrid is assessing a GitHub automation that her developers want to adopt. Her first question is whether the AI inside it can run any shell command it likes.

For Claude Code Action, the documentation's answer is no: Claude cannot run Bash commands unchecked. A Bash command runs only if one of two conditions holds. Either an allow rule, an entry that permits a given tool call, covers the command, or the safety review passes it. The second path matters for Ingrid's assessment, because in auto mode, the default, a call outside the allow rules can still run once the safety review passes it. If she wants a strict list, the documentation points to `--permission-mode acceptEdits`.